**A structured program on working with AI in science**

A scientist who wants a structured way to learn an AI-fluent approach to research, and who has roughly 3 hours to spend, can find one on Claude Academy. The program is divided into 40 lessons and awards no badge on completion. Its name is AI Fluency for Scientists, and it currently carries a beta label.